`claude_artifact_duplicated` is the Claude Compliance API activity type for a user copying an artifact that they could view into a new artifact that they own. The user who created the copy is the actor, and the source artifact is not modified. Two neighboring types in the GET `/v1/compliance/activities` feed are `claude_artifact_created`, recorded when an artifact is created, and `claude_artifact_access_failed`, recorded when an attempt to access an artifact fails.